Four headings with a few short bullets under each can describe a project to Claude Code. One group lists commands, a second states conventions, a third outlines the architecture, and the last is titled "Things Claude gets wrong." This markdown layout is the one used for an insurer's customer portal in Claude Academy's AI-native SDLC playbook, as its example of CLAUDE.md, the file Claude reads when each session opens.